# Troubleshooting: behavior that changed after a Claude Desktop update

These entries cover managed Claude Desktop devices where users report a difference although nobody edited the configuration. In each case an existing key gained a wider effect.

**Plugins from a marketplace that a user added have stopped loading.**
Check whether `userPluginMarketplacesEnabled` is `false`. Before v2.16120.0 (2026-09-29), that value only blocked adding marketplaces. That release also hid marketplaces the organization did not provision in every tab and refused installs and updates from them. Sessions the app starts then load plugins from four places only: the organization's marketplaces, the organization plugins directory, the app's own uploads and the user's own skills folder. A device that already had `false` loses the user-added plugins once the app updates. Nothing has been deleted; removing the key or setting it to `true` brings them back.

**A chat cannot read one of its project's folders.**
Look at `allowedWorkspaceFolders`. Claude Desktop v2.19675.1 (2026-10-05) extended the key so that, when it is set, a chat can read only those project folders that lie inside a listed folder. Compare the unreadable folder's path with the list.

**The model picker shows one entry for a model, and new sessions start at 1M.**
This comes from `inferenceModels[].prefer1m` or `modelPrefer1mContext`, the preferences for 1M context. Claude Desktop v2.31226.0 (2026-10-08) began showing a single picker entry for every model that offers 1M and has the preference, and starting that model's new sessions at 1M regardless of which entry the user had chosen. Older releases did less: they moved the starting selection of the first model only.